A tabletop role-playing companion keeps a campaign going for months. Each turn resends the whole conversation, along with map pictures and a large rulebook, until the Claude API begins rejecting the calls with HTTP 413.

That status, error type `request_too_large`, means that the request body exceeds the maximum size or that image data is too large. It is not retryable, so the input has to shrink. The three remedies line up with the app's three kinds of content:

- Truncate the conversation history, dropping older turns.
- Compress or resize the map images before sending them.
- Split the rulebook into chunks and stop sending it whole.

A related failure has a different code. Input over the model's context window returns 400 `invalid_request_error` with `prompt is too long`, not a 413.